**Why `composer require` for a package I already have?** `anthropic-ai/sdk` is in my PHP project. I thought `require` was for adding dependencies and `update` was for upgrading them.

**Answer:** For this upgrade, `composer update` alone falls short because it never goes outside the version constraint your project currently sets. Reaching 1.0.0 of Anthropic's PHP SDK, the first release that uses Claude API version `2026-10-21`, takes this command:

```bash
composer require "anthropic-ai/sdk"
```

Installing 1.0.0 changes the API version that your requests use. Fix the breaking changes that affect your app, make the code changes the new SDK needs, test against `2026-10-21`, and release it all together. Amazon Bedrock calls to models numbered 4.6 or lower keep their current SDK version.